Sofia ordered 100 bags of dog food for her pet store, and the distributor replies that only 40 can ship now. She needs to know whether her shelves will empty sooner than planned.

The inventory-planner skill in Anthropic's Small Business plugin gives Claude instructions for when a vendor comes back with a substitution or a partial shipment. First, Claude is to recompute days of cover, the number of days the stock will last, on what is actually coming and not on what was ordered. Second, it is to report the gap and say whether that gap changes the stockout date, the day the item runs out.

For Sofia, the calculation uses 40 bags. The report names the 60 missing bags and tells her whether the date she runs out has moved.